The escalation question in `cold-start-interview`, the setup skill of Anthropic's product-legal plugin (anthropics/claude-for-legal), asks who signs off when a review finds something needing a more senior person. Its examples are a launch risk above policy calibration, a marketing claim that needs scrutiny, a novel issue, or a decision above the user's authority. The user answers with a name, a role, or "I decide myself." From this, `/launch-review`, `/is-this-a-problem` and `/marketing-claims-review` know when to say "you can handle this" versus "loop in [X]."